**Proposal review: an invoice-entry agent that spans a web portal and a desktop app**

The proposal has Claude read invoices in a web portal and type them into a desktop accounting program, using the browser and computer toolset classes from the Python SDK. Three revisions are requested.

**1. Change the API.** The draft places the agent in Managed Agents, which does not offer the browser and computer use SDK toolsets. The classes are available in beta on the Messages API, where the SDK's tool runner can drive the agentic loop. In this sketch, `browser` and `desktop` are instances of the team's own driver classes, the code that operates the browser and the desktop, and `client` is the SDK client:

```python
runner = client.beta.messages.tool_runner(
    model="claude-sonnet-5-5",
    max_tokens=1024,
    tools=[browser, desktop],
    messages=[{"role": "user", "content": "Enter the open invoice into the accounting app."}],
    stream=True,
    run_tools_eagerly=True,
)
for stream in runner:
    print(stream.get_final_message())
```

**2. Pick a portable model.** The hosting platform is undecided, so the model should come from those listed by every supporting platform. There are six: Claude Opus 5.5, Claude Opus 5, Claude Opus 4.8, Claude Sonnet 5.5, Claude Sonnet 5 and Claude Haiku 5.5. The sketch uses Claude Sonnet 5.5 for that reason.

**3. Split the study and security work in two.** The draft treats the toolsets as one subject, but each rests on a different tool. The engineer on the desktop side needs the computer use tool: its 17 tools, its coordinates and its image limits. The engineer on the portal side needs the browser use tool: its member tools and the `browser_state` block. Security considerations are specific to each tool, so reviewing one set doesn't cover the other.